**`ValidationError` and `AuthenticationError` in the sample tests**

`ValidationError` and `AuthenticationError` are the two exceptions that the sample authentication tests in Anthropic's guide "Scaling agentic coding across your organization" expect. Bad registration input, such as a malformed email or a weak password, should raise `ValidationError`. A failed login should raise `AuthenticationError`, with the message "Invalid credentials" for an unknown email and for a wrong password alike.

```python
with pytest.raises(ValidationError) as exc_info:
    auth_system.register(**invalid_data)
assert "Invalid email format" in str(exc_info.value)
```